`client_secret is missing` appears in `main.log` after the browser sign-in to a Google MCP server succeeds but the server's entry has no **Client secret**. In Claude Desktop on third-party inference, the fix is to enter the secret of the OAuth client named in **Client ID**, with **Authorization server** set to `["https://accounts.google.com"]`. For configuration managed through MDM or a bootstrap server, a complete `managedMcpServers` entry for BigQuery looks like this:

```json
{
  "name": "BigQuery",
  "transport": "http",
  "url": "https://bigquery.googleapis.com/mcp",
  "oauth": {
    "clientId": "CLIENT_ID.apps.googleusercontent.com",
    "clientSecret": "GOCSPX-YOUR_CLIENT_SECRET",
    "authorizationServer": ["https://accounts.google.com"]
  }
}
```